A forward proxy in your network affects a Docker Compose install of a Claude Enterprise MCP tunnel in three ways. Its setup precedes the install, unless it was already done for this install or you are adding a host, which copies the first host's files. Images that you built for it must be built again if they came from a release other than the one you are verifying. And where the organization has an IP allowlist, an Owner adds the egress address of the deployment or of its forward proxy.